A domain entry update in the Claude Tag API (beta, Claude Enterprise organizations only) is a partial edit of a rule that allows or blocks Claude's requests to hosts. Any field missing from the request keeps its stored value, and the entry retains its `apr_` ID. This Python SDK call changes the methods and leaves the hosts alone:

```python
client = anthropic.Anthropic()

domain = client.beta.organization.claude_tag.bundles.domains.update(
    "apr_01Tk7mWb4XcQ9dF2yLs8Vn3e",
    bundle_id="capp_011CZkZjLP1cWxj5EtMmdgbq",
    match={"methods": ["GET", "HEAD", "OPTIONS", "POST"]},
)
```